**An agent we had paused is working again after ops rolled the database back. Nobody unpaused it. What happened? We self-host Claude Managed Agents.**

The backup was most likely older than your pause. When the server's database is restored, any pause request newer than the backup is lost, so the agent can work again without an unpause request. The same holds for a forced stop: one that was made after the backup doesn't survive the restore.

For example, if the backup was taken in the morning and you paused the agent at noon, restoring that backup discards the pause. Before any restore, compare the backup's time with each pause (the agent's `status.paused_reason.paused_at` value) and each forced stop to see which ones would be lost.